**`Error editing file` from the worktree-isolation guard**

`Error editing file` is the short line that Claude Code's conversation view shows when the worktree-isolation guard blocks a file edit because the path can't be safely resolved. The guard keeps worktree-isolated sessions and subagents from reaching the shared checkout. To read the full message, open the transcript view with `Ctrl+O`. Commands are reported differently: a blocked command prints the message in its command output, and the text ends with `re-run the command from its direct symlink-free path`.